**Q: I thought adding an MCP server to Claude Code was a terminal-only thing. I mostly work in VS Code. Am I stuck with the CLI?**

No. The Claude Code CLI is one way to add a Model Context Protocol (MCP) server, meaning a local program or hosted service that gives Claude Code extra tools, but it isn't the only way. You can also add servers from other surfaces, including VS Code, the desktop app, and the web.

If you do use the CLI, the command is `claude mcp add`, run in your terminal. For example, this registers the hosted Claude Code documentation server:

```bash
claude mcp add --transport http claude-code-docs https://code.claude.com/docs/mcp
```